**How long does Sealed Safety Data stay in a Google Cloud Storage bucket?**

*Using GCS for Enterprise Frontier Safeguards. What deletes the data, and can I adjust the timing?*

Each object lasts until it's 28 days old. When a Google Cloud Storage bucket serves as customer-owned storage for Enterprise Frontier Safeguards (EFS, in beta), the bucket's own lifecycle rules do the deleting: they remove every object of Sealed Safety Data, the data that a workspace's safeguards storage holds, after it reaches that age.

The timing isn't yours to tune. Don't change those lifecycle rules, whether to shorten the 28 days or to extend them. Amazon S3 buckets work differently, so this figure is specific to Google Cloud Storage.